`/merger-model`, a command of the Investment Banking plugin in Anthropic's anthropics/financial-services repository, carries an argument hint that shows what the user should type after the command name. The hint appears in the front matter of the command file:

```
argument-hint: "[acquirer] acquiring [target]"
```

The first placeholder, `[acquirer]`, stands for the buying company, and the second, `[target]`, stands for the company being bought.